**`WWW-Authenticate` on a connector's `401`**

`WWW-Authenticate` on a `401` response is one place where a remote MCP server can name its OAuth protected-resource metadata. If it is the only place, with nothing at a well-known path, the Claude for M365 add-ins on Bedrock, Vertex AI, Foundry, or an LLM gateway require the server to list the header in `Access-Control-Expose-Headers` as well. The add-in ignores the address in the header unless it is on the MCP server's own origin.